**Service principal, workload identity, managed identity: Entra ID options for Foundry**

Microsoft Entra ID takes over on a self-hosted Claude Managed Agents server with `inference.provider: foundry` when `ANTHROPIC_FOUNDRY_API_KEY` is unset. The server obtains a token for one of three identities:

- a service principal, set with `AZURE_TENANT_ID`, `AZURE_CLIENT_ID`, and `AZURE_CLIENT_SECRET`
- a workload identity on Azure Kubernetes Service
- a managed identity

Whichever it is must hold an Azure role on the Foundry resource that allows calls to the resource's model deployments.